A developer at an insurance startup is defining types for her client library and wants the class names to match the official ones. She needs to know what the returned shapes for groups are called and how many there are.

The Groups part of the Claude Compliance API reference defines two response objects: `GroupRetrieveResponse` and `GroupListResponse`. Each is an object, and each carries the same description: "Group information for compliance responses."

She can therefore create two types, one named `GroupRetrieveResponse` and one named `GroupListResponse`, and give both that sentence as their documentation comment. The reference presents them under the headings Group Retrieve Response and Group List Response, alongside the group endpoints `GET /v1/compliance/groups` and `GET /v1/compliance/groups/{group_id}`.